**New to this. Can I put a content filter in front of Claude Code when it runs on Amazon Bedrock, and what do I set up on the AWS side?**

Amazon Bedrock Guardrails give you content filtering for Claude Code. On the AWS side, create a Guardrail in the Amazon Bedrock console and publish a version of it. If you use cross-region inference profiles, such as model IDs prefixed with `us.` or `global.`, also enable Cross-Region inference on the Guardrail.

Once the version is published, apply the Guardrail to Claude Code. You can do that through a Claude apps gateway, or, without a gateway, by adding the Guardrail's identifier and version headers to your Claude Code settings file through `ANTHROPIC_CUSTOM_HEADERS`.